After hand-editing her plugin's event configuration late in the day, Mei is not sure she closed every bracket or nested the entries correctly. She wants to know before she restarts Claude Code.

Anthropic's plugin-dev toolkit has a tool for this in its hook-development skill. The utility `validate-hook-schema.sh` validates the structure and syntax of a plugin's hooks.json file, the file that defines its hooks (scripts or prompts that run on Claude Code events). It is run with the configuration path as its argument:

```bash
scripts/validate-hook-schema.sh hooks/hooks.json
```

The check matters because Claude Code validates hooks when it starts, and invalid JSON in hooks.json causes a loading failure. Hook configuration changes also need a restart to take effect, so Mei runs the validator first and restarts afterward.